**Hi! One of our customers rebranded and I'd like their Claude API user profile to show the new name. How, and is there a length cap?**

Send the optional `name` body parameter to the Update User Profile endpoint, `POST /v1/user_profiles/{user_profile_id}`. When `name` is present it replaces the stored name, and when it's omitted the name stays unchanged.

```json
{"name": "Example User"}
```

The parameter's type is string or null, and the string must be 1 to 255 characters long (`minLength: 1`, `maxLength: 255`). An empty string falls below that minimum. The other fields of the profile, such as `metadata` and `access_type`, keep their values when you send only the name.